# Port, address and startup errors of the MCP Apps quickstart server

Port 3000 on `127.0.0.1` is where the JavaScript MCP Apps quickstart server listens, unless the `PORT` environment variable names another port. This server supplies an MCP App, which is interactive UI for a Claude conversation. If the port is already in use, Express 5 throws nothing and passes an error to the `app.listen` callback, so the code logs it and exits with status 1. JSON parsing and localhost protection come with the Express app, which is made by `createMcpExpressApp()` from `@modelcontextprotocol/sdk/server/express.js`.

```js
const app = createMcpExpressApp();
const PORT = Number(process.env.PORT ?? 3000);
app.listen(PORT, '127.0.0.1', (err) => { // Express 5 reports a taken port here instead of throwing
  if (err) { console.error(`failed to listen on ${PORT}: ${err.message}`); process.exit(1); }
});
```